**16 pairs, 64-character keys, 512-character values**

Sixteen key-value pairs is the most that a memory store, a workspace-scoped container for agent memories on the Claude API, can carry after an update. Keys must fall between 1 and 64 characters, and values cannot exceed 512 characters. A store that already holds 16 pairs therefore has room for a new key only if another is removed, which is done by setting it to `null`. These bounds govern the `metadata` body parameter of the beta Update a Memory Store endpoint.